**Preserved thinking: two default groups**

The nine Claude models with preserved thinking all run the prefix check, which fails when content ahead of a resent thinking block has changed. With the beta setting `prefix_mismatch_behavior` unset, they respond in two ways:

* **400 error:** Claude Fable 5.2, Claude Mythos 5.2, Claude Mythos 5.1, Claude Opus 5.6, Claude Sonnet 5.6.
* **Possible 400 error:** Claude Fable 5.1, Claude Opus 5.5, Claude Sonnet 5.5, Claude Haiku 5.5.

Message Batches API items are an exception: with the setting unset they get no error, and the API can drop the failing blocks.